The Claude Tag Update Slack Workspace endpoint (`POST /v1/organizations/claude_tag/slack_workspaces/{id}`, beta, Claude API) has an example 200 response with seven top-level fields: `id`, `created_at`, `settings`, `slack`, `sources`, `type` and `updated_at`. The `slack` field is an object containing `workspace_id`, and `type` has the value `"slack_workspace"`. Both `created_at` and `updated_at` are shown as timestamps in the form `2019-12-27T18:11:19.117Z`.